**Claude Desktop policy**

A Claude Desktop policy is a set of settings that an organization's device management tool installs on each computer running Claude Desktop. On macOS it takes the form of a configuration profile, and on Windows it takes the form of registry values. Administrators who prepare computers for Cowork (local mode) under the HIPAA configuration on Claude Enterprise plans can use the policy for three jobs: restricting sign-in to their organization, turning off local MCP servers and desktop extensions, and keeping session content out of Cowork monitoring events.